The architecture in the Zoom plugin's Immersive Experiences guide splits a Zoom Layers API app into a host side and a participant side. The host controls the layout from a UI panel, and participants receive it via Socket.io or a backend. Each side then makes matching calls: `runRenderingContext()`, followed by `drawParticipant()` repeated N times for the participants, and `drawImage()` for the background. Participants use the same positions and the same background as the host.